**Briefing: tracking, audit and planning in TikTok Ads Skills by PaidSync.ai**

*Subject.* TikTok Ads Skills by PaidSync.ai is a plugin in the Claude marketplace. Its six TikTok Ads skills cover campaign build, results recap, creative fatigue, wasted spend, account audit, and a pixel and Events API check. Three of the six deal with what an account optimises for, each from a different side, according to the plugin's listing.

*Whether TikTok hears about results.* `tiktok-pixel-events-check` establishes whether TikTok is told about the sales and leads that an account optimises for. Among its checks are each key event received by the TikTok Pixel and the Events API, the click ID, and deduplication by event ID, meaning the removal of duplicate events.

*Whether the existing setup holds up.* An end-to-end audit of a TikTok Ads Manager account is the job of `tiktok-account-audit`, and tracking comes first in it. The audit also asks whether each ad group can leave learning on its optimisation event. Attribution settings, the structure of campaigns and ad groups, and the budget split are covered too.

*What a new campaign should contain.* Given a short brief, `tiktok-campaign-build` plans a complete TikTok campaign, and the optimisation event is one item in that plan. The others include the objective, budget and bid, ad groups with locations, audiences and placements, and ads with ad text counted to the limit.

*How they relate.* The build skill plans a campaign's optimisation event, the audit tests ad groups against theirs, and the pixel check looks at whether the key events reach TikTok.